**Q: So with the client-review skill I end up with a one-page summary I can get as Word or PDF, plus a chart. Have I got that right?**

Yes, and there are three more items. The Output step of the client-review skill, which sits in the meeting-prep-agent plugin of Anthropic's anthropics/financial-services repository, lists five deliverables. They are a one-page client review summary in Word or PDF, a performance table with benchmarks, an allocation pie chart showing current vs. target, recommended action items, and a meeting agenda. Output is the last of the skill's six workflow steps, following Proactive Recommendations.